Location explains why self-hosted Claude Managed Agents can call tools that exist only on an organization's network: the server's connections to Model Context Protocol (MCP) servers start within that network. They go to allowlisted hosts and nowhere else. A team can therefore let agents use internal-only tools, or read and update data in a service such as its issue tracker, without an MCP tunnel.